# Worked Example: Checking a Claude User Profile on Google Cloud (Anthropic Managed)

A developer has a profile ID stored in `USER_PROFILE_ID` and wants to see what Claude's user profile record holds for it. A user profile is a record of an entity that a platform serves, and its `id` is the value that Messages, Message Batches and token counting requests can send in the `anthropic-user-profile-id` header to attribute a request to that entity. The lookup itself puts the ID in the URL path.

**The request.** On Google Cloud (Anthropic managed), the developer runs:

```bash
curl https://claude.googleapis.com/v1/projects/$ANTHROPIC_GOOGLE_CLOUD_PROJECT/locations/global/claudeOrganization/invoke/v1/user_profiles/$USER_PROFILE_ID \
    -H 'anthropic-version: 2026-10-21' \
    -H "Authorization: Bearer $(gcloud auth application-default print-access-token)"
```

The URL has two parts. The first runs from `claude.googleapis.com` through the project, `locations/global`, `claudeOrganization` and `invoke`. The second is the Get User Profile path, `/v1/user_profiles/{user_profile_id}`. The shell runs `gcloud auth application-default print-access-token` and inserts the resulting access token into the `Authorization` header.

**The check.** The developer wants the program details, so they go to the `programs` object. Suppose the response matches the endpoint's sample. These paths would then hold the following values:

| Path | Value |
|---|---|
| `programs.cyber.requirements` | `null` |
| `programs.cyber.status` | `"active"` |
| `programs.cyber.tiers.a.status` | `"inactive"` |
| `programs.cyber.tiers.b.status` | `"inactive"` |
| `programs.cyber.tiers.c.status` | `"inactive"` |
| `programs.efs` | `null` |

Four different `status` fields appear under `cyber`: one for `cyber` itself and one for each of the tiers `a`, `b` and `c`. To learn the status of tier `b`, the developer reads `programs.cyber.tiers.b.status`, because the value one level above the tiers is a separate field.